The basic `curl` command for the Claude Messages API has three parts: the endpoint URL, three `-H` headers and a `-d` JSON body. The headers declare the content type, pass the key stored in `ANTHROPIC_API_KEY` and set the API version. The body picks the model `claude-opus-5-6`, sets `max_tokens` to 16000 and holds one user message.

```bash
curl https://api.anthropic.com/v1/messages -H "Content-Type: application/json" -H "x-api-key: $ANTHROPIC_API_KEY" -H "anthropic-version: 2026-10-21" -d '{"model":"claude-opus-5-6","max_tokens":16000,"messages":[{"role":"user","content":"Hello"}]}'
```